**Leave tracker in employment-legal: what's the command, and what arguments?**

The command for the `leave-tracker` skill in Anthropic's Employment Counsel plugin (`employment-legal`) is:

```
/employment-legal:leave-tracker
```

It takes no arguments. The skill's frontmatter, the metadata block at the top of its `SKILL.md` file, says so in its hint:

```
argument-hint: "[no arguments — works from HRIS or leave-register.yaml]"
```

The leave data comes from one of two places: a connected HRIS (the company's HR information system) or a file named `leave-register.yaml`. That file's location is `~/.claude/plugins/config/claude-for-legal/employment-legal/leave-register.yaml`. From that data the skill checks open leaves with hard legal deadlines and surfaces those needing a decision or action.